**How do I tell `/claude-api managed-agents-secure` which agent to check? I don't see an argument in the command a teammate sent me.**

Put the agent's ID after the subcommand. If you leave it off, the skill asks for it, so the bare form works too:

```text
/claude-api managed-agents-secure
```

The subcommand is part of the `claude-api` skill bundled with Claude Code. It compares the settings of an agent in Claude Managed Agents (beta) with the guide "Secure your Managed Agents deployment". The check changes nothing, which leaves any recommended updates for you to apply. Before running it, set up the `ant` CLI for the agent's workspace and use a current version of Claude Code.